# Decision Guide: Choosing a Hookify Approach

Anthropic's hookify plugin spares users from editing complex `hooks.json` files. Its rules are small markdown files: YAML frontmatter lists the patterns to watch, and the body is the message displayed on a match. No coding is required.

**If you can already name the behavior,** describe it as an argument and hookify builds a rule from your explicit instructions:

```
/hookify Don't use console.log in TypeScript files
```

**If you only know that something keeps going wrong,** run `/hookify` alone. It examines the recent conversation for behaviors you have corrected or found frustrating.

**If a shell command could destroy data,** follow the hookify README's `block-destructive-ops` example, under which Claude may not execute matching commands:

```markdown
---
name: block-destructive-ops
enabled: true
event: bash
pattern: rm\s+-rf|dd\s+if=|mkfs|format
action: block
---
```

**If you write or adjust a pattern yourself,** use Python regex syntax. In the rule above, `\s` stands for whitespace and `|` separates alternatives. Use `\.` for a literal dot and `.*` to match anything.

**If work should not end untested,** consider the README's `require-tests-run` example, which blocks Claude from stopping when no test commands show up in the session transcript:

```markdown
---
name: require-tests-run
enabled: false
event: stop
action: block
conditions:
  - field: transcript
    operator: not_contains
    pattern: npm test|pytest|cargo test
---
```

The example comes with `enabled: false`, and the README advises enabling it only when you want strict enforcement.